Token and cost data in the Claude Code Analytics API is broken down by Claude model, which lets an organization see the token usage and the cost associated with each model in Claude Code. The cost values are estimates and should be labeled that way in any report. This data supports cost analysis, covers one day per request, and is accessed with Admin API credentials.